Months of commits on a crossword app's puzzle generator sit in a branch named `agent/generator-v2`, and two humans have started committing there too. One of them asks whether a server setting can stop an agent from overwriting it.

The server for self-hosted Claude Managed Agents can't block that. The app's settings file lists `refs/heads/agent/` under `git.allowed_push_refs`, the setting that names the branches agents can push to. An entry with a trailing `/` allows every branch under it, and that includes `agent/generator-v2`.

Agents can force push to any allowed branch, and a force push can erase the branch's history. The only place where a force push can be blocked is the Git host. The developer therefore protects `agent/generator-v2` on the host itself, along with any other important branch that the entry covers.